Draining the queue is the task of a webhook handler in a self-hosted Claude Managed Agents deployment (beta), in contrast to an always-on worker, which polls continuously. In Python, the sample handler does this in an async loop configured with `drain=True`, `block_ms=None`, `reclaim_older_than_ms=2000`, and `auto_stop=False`. Those arguments, with the environment's ID and key, go to the SDK's work poller:

```python
async for work in client.beta.environments.work.poller(environment_id=environment_id, environment_key=environment_key, block_ms=None, reclaim_older_than_ms=2000, drain=True, auto_stop=False):
    ...
```